The unified Claude app, which merges Claude Cowork and chat, lets a user choose how Claude checks in. Anthropic's September 16, 2026 announcement said that by default Claude asks before taking an action. A user who prefers fewer interruptions can turn on an option under which Claude keeps working and checks in only when something needs a closer look. Anthropic added, "You keep the final say."